Meta's official API is not where the Instagram data in one Claude marketplace connector comes from. Instead, third-party sources combined with the vendor's own first-party collection supply its data for both Instagram and TikTok. With that data, Claude can search Instagram and TikTok for outlier content and creators and discover Instagram profiles and reels that are public. The connector that discloses this arrangement in its listing is vidIQ.